**Who runs the edits, and does ZDR apply?**

*I figured Claude's text editor tool edits files on Anthropic's servers, which would rule out zero data retention. Correct?*

Both halves of that are mistaken. The text editor tool is a client-side tool: it runs in your own environment, where your application handles commands such as `view` and `str_replace` and returns the outcome to Claude as a `tool_result`. It is also eligible for zero data retention (ZDR). That status applies to the `/v1/messages` endpoint used with the `text_editor` tool. One exception needs attention: restrictions apply to Covered Models, so check whether the Claude model you plan to call is one of them before treating its requests as eligible without restriction.